Two enabled Claude Code plugins with an identical name can result in one plugin's hooks being left out. A person wondering why a plugin's hooks are missing can check for this cause by running `/plugin`: Claude Code 2.1.296 (October 9, 2026) added a note there that marks the plugin whose hooks were omitted for that reason.